**Q: My wait loop never exits. I check `batch.processing_status` every minute on the batch I got at submission. Claude Message Batches, Rust.**

You are rereading the object from submission time. To see the current status, fetch the batch again and assign the new value to `batch` on every pass:

```rust
let batches = client.messages().batches();
let mut batch = batches.create(requests).await?;

while batch.processing_status != MessageBatchProcessingStatus::Ended {
    tokio::time::sleep(std::time::Duration::from_secs(60)).await;
    batch = batches.retrieve(&batch.id).await?;
}
```

In the Anthropic Rust SDK the loop condition compares `processing_status` with `MessageBatchProcessingStatus::Ended`. While they differ, the code sleeps and then reassigns `batch` from `retrieve`. Sixty seconds is an example interval. The sleep needs Tokio's `time` feature (`cargo add tokio --features time`), and the loop may run for a long while, as a batch can take up to 24 hours.